**Comparison: rules and NLP versus Claude with constructed context at Carta Healthcare**

Carta Healthcare extracts data for clinical registries from patient records. Anthropic's April 8, 2026 article describes two approaches to the task, one the company left behind and one it uses in its Lighthouse platform.

| | Rules and natural language processing (NLP) | Claude in Lighthouse |
|---|---|---|
| Method | Map how clinicians document findings and build extraction logic around those patterns | Reason across clinical documentation assembled at runtime |
| Place in Carta Healthcare's history | Early systems used NLP | Chosen after evaluating several models |
| Main difficulty | Inconsistent documentation | Constructing the right context |

The article says rules and NLP cope with predictable documentation but fall short here, because a finding held in a structured field at one hospital is free text in a note at another. Mistakes become flawed quality data that undermines the registry. The questions also demand judgment. The most recent glucose before a procedure depends on the exact start time and a lab value preceding it, and whether aspirin was prescribed at discharge depends on separating a take-home order from a dose given during the stay.

Pattern recognition could not replicate clinical judgment. "That's where Carta Healthcare started years ago with NLP, and it's exactly why we moved to LLMs," says Hannah Glaser, Applied AI Applications Manager. On Claude, she says: "No other model we evaluated showed the same capability for understanding and interpreting clinical documentation."

Changing approaches left hard engineering to do: a pipeline that assembles the right documentation, timeframe and priority order at runtime. Software Engineering Manager Matthew Mazzanti says, "The hardest problems we solved weren't about building a perfect prompt, they were about context construction."